When Anthropic writes inference data from a Workspace into a bucket held in the organization's own cloud account, that bucket is what the Claude API calls External Storage. The data comes from every Workspace to which the storage has been attached. In API responses, such as the one from the beta Update External Storage endpoint, the bucket appears as a `BetaExternalStorage` object.